**Re-baselining after a switch to `claude-fable-5-2`**

Re-baselining means measuring cost and latency again on the new model instead of reusing old figures, and it is one of the closing steps of a move from Claude Fable 5 to Claude Fable 5.2. It goes with a fresh effort sweep, in which you compare effort levels (how deeply the model thinks) on your own evals. The remaining step is a review of system prompts, skills and other instructions that were designed for earlier models and carried over.